**I ran `ant auth login --profile admin --admin` in a dedicated terminal, so my other terminals are unaffected, right?**

Not entirely. Environment variable changes, such as `unset ANTHROPIC_API_KEY` or exporting `ANTHROPIC_AUTH_TOKEN`, stay in the shell where you made them. The active profile doesn't. It's the stored sign-in that Anthropic's `ant` CLI uses when a command names no profile, and your other shells use it too.

Your sign-in made `admin` the active profile. Until you switch back, any client in those other terminals that relies on the active profile, the `ant` CLI included, can run as an admin. If `default` was active before, restore it with:

```bash
ant profile activate default
```